**Beginner here, using Python. What's the easiest way to run a multi-turn Claude conversation on a message thread?**

Use the Python SDK's thread helper for the message threads beta. `client.beta.messages.thread(...)` accepts the same fields as a Messages request and returns a helper object without calling the API.

```python
client = anthropic.Anthropic()

thread = client.beta.messages.thread(
    model="claude-opus-5-6",
    max_tokens=1024,
    cache_control={"type": "ephemeral"},
    system="You are a patient chess coach.",
)

thread.send({"role": "user", "content": "What is a fork?"})
reply = thread.send({"role": "user", "content": "Show me one with a knight."})
```

The first `thread.send` creates the thread with the full conversation. The second continues it and transmits only the new message. The helper adds the `message-threads-2026-08-12` beta header for you, and `cache_control` is optional.